# Briefing: Access, Authentication and Excluded Data in the AthenaHQ Plugin for Claude

**What the plugin is.** The Claude marketplace lists an AthenaHQ plugin through which authorized users analyze their brand's AI visibility and manage their AthenaHQ workspace from Claude. It brings metrics, sources, competitor benchmarks and content workflows into the conversation.

**How a user signs in.** Two authentication methods are supported: AthenaHQ OAuth, or an API key.

**What the account can reach.** The authenticated AthenaHQ account sets the boundary. The plugin's access extends only to the organization and the websites available to that account, so a website outside the account's reach is outside the plugin's reach too.

**What the user can check about the account.** One of the plugin's capability groups, called account context, covers four things:

- the websites that are accessible
- date ranges
- lookups of authorized users
- credit usage

**What is left out of results.** A specific exclusion applies to Claude-authenticated sessions. In those sessions, the text of answers sourced from Claude is not returned. The exclusion also reaches the records derived from those answers, namely prompt records, source records and finding records. Data from the other engines that AthenaHQ supports remains available.

**How the two limits differ.** The account limit is about scope: which organization and which websites can be accessed. The Claude exclusion is about origin: which engine produced the answer. A user in a Claude-authenticated session with access to a website can get results for it from other supported engines, while the Claude-sourced answer text and its derived records are withheld.